**`--mcp-config` and `--ide` in bare mode**

`--mcp-config` is one way to supply MCP servers on the Claude Code command line, and in bare mode (`--bare`) servers supplied on the command line are the only ones that connect. `--ide` matters for interactive bare sessions: Claude Code skips the automatic IDE connection there unless the flag is passed. In versions before v2.1.286, an interactive `--bare` session connected the MCP servers that a normal session would.